Up about 7.5 percentage points in coding pass rate, down about 4 percentage points in browse-comprehension accuracy: those are the two internal Anthropic results to weigh before changing how a Claude Haiku 4.5 executor is told to consult its advisor model. The browsing benchmark had n = 1,266, and the baseline in both cases was the built-in default of the advisor tool (beta, Claude API). Both figures come from close variants of Anthropic's alternative Haiku system prompt for coding workloads, whose Hard rule gained its exemption for read-only commands only after the coding measurement.